A reader who wants a contact's identity, role and relationship status gets them in two sentences at the top of a Common Room profile. Below that come the title, company, email, LinkedIn URL and other profiles, meaning Twitter/X, GitHub and a CRM link where one is available. Any returned scores follow, each as a raw value or a percentile. These parts are named Overview, Details and Scores in the template of contact-research, a skill in the partner-built Common Room plugin in anthropics/knowledge-work-plugins.